Shop is a plugin for Claude, listed on the Claude marketplace at claude.com/marketplace/plugins/shop under the tagline "All your favorite brands." A user types what they are shopping for into Claude, and the plugin returns recommended products. The listing offers gift ideas and snowproof boots as sample searches. According to the listing, the recommendations range from local stores to the world's biggest brands.